**One query engine per company, first 100 pages only**

Pages past the first 100 of either 10-K filing are never indexed in the Claude Cookbook's Python recipe SubQuestionQueryEngine (March 1, 2024), because the loaded page lists are sliced with `[:100]`. Uber and Lyft each end up with a dedicated LlamaIndex query engine, created with `similarity_top_k=5` and answering through Claude Opus 5.5. Behind each engine sits a `VectorStoreIndex` imported from `llama_index.core`; here `lyft_docs` holds Lyft's loaded pages.

```python
from llama_index.core import VectorStoreIndex
lyft_index = VectorStoreIndex.from_documents(lyft_docs[:100])
lyft_engine = lyft_index.as_query_engine(similarity_top_k=5)
```